Where does the form live? A developer at a moving company, whose dispatchers use a Claude-based crew briefing generator on Claude Platform, has been told that Anthropic must approve the company before a safeguards program can be turned on.

The program is Enterprise Frontier Safeguards (EFS, in beta), and the application is in Anthropic's Verification Portal. On Claude Platform, she does this:

1. Open https://portal.anthropic.com/programs/efs-application and sign in with her Console account. If she creates an account, she selects **Company or organization**.
2. Select the organization that applies.
3. Click **Start application** and follow the prompts.

She needs the Organization Admin role in the applying organization and in each organization already linked to it in the portal, plus a sign-in with a work email address on the company's domain. An individual account can't apply.